Amedeo Guffanti, Global Managing Director of the Activation Business Line at JAKALA, commented on how staff attitudes changed after the Milan data and AI company put Claude-based agents to work. In Anthropic's case study of JAKALA, he said that teams who initially feared automation became its strongest advocates "once they saw the shift in repetitive work translating into more interesting assignments, not fewer assignments."